**Q: Where do the Claude models in Microsoft 365 Copilot run, and whose terms cover them?**

According to Anthropic's September 24, 2025 announcement, the Anthropic models used in Microsoft 365 Copilot are hosted outside Microsoft-managed environments. They are subject to Anthropic's Terms and Conditions. The models offered at that launch were Claude Opus 4.1 in Microsoft's Researcher agent, and both Claude Sonnet 4 and Claude Opus 4.1 in Copilot Studio, Microsoft's tool for building agents. Customers reached them by opting in through Microsoft's Frontier Program, and an organization's admin could enable access in the Microsoft 365 admin center.